**Which Claude Enterprise members are uncapped, and which can't go beyond their plan's included usage?**

*New to the Python SDK, and I keep mixing up the two cases.*

Read `amount` on each member's effective row, the row showing the limit that actually applies to them. In the Spend Limits API, `null` there means unlimited, while the string `"0"` restricts the member to their plan's included usage. This loop, run with an Enterprise Admin API key that has the `read:spend_limits` scope, labels the null case:

```python
import anthropic

client = anthropic.Anthropic()

effective_limits = client.beta.organization.spend_limits.effective.list(limit=20)

for effective_limit in effective_limits:
    scope = effective_limit.scope
    if scope.type == "user":
        amount = effective_limit.amount or "unlimited"
        print(f"{scope.user_id}: {amount}")
```

A `"0"` still prints as `0`, since a non-empty string is truthy in Python.